**Worked Example: A Security Engineer Reviews a Claude Desktop on 3P Deployment**

Priya's company runs Claude Desktop on third-party (3P) mode, which sends inference to a provider the company configured, and manages it from the Enterprise Admin Console on claude.ai. An administrator recently turned on usage analytics to see per-user token and cost figures, and Priya is asked to document the deployment's security picture.

She starts at the Anthropic Trust Center (https://trust.anthropic.com), because that is where Anthropic publishes security architecture, threat-model, and data-flow documentation for Claude Desktop and for Claude Desktop on 3P.

Next she notices that several engineers also use Claude Code on its own, outside Claude Desktop. Because usage analytics is active for the organization, Anthropic records those engineers' Claude Code settings downloads. She writes down three items each record includes: the user's Claude account ID, the time, and the version of Claude Code. She notes that this recording applies while usage analytics remains on.

During testing, Priya finds behavior she believes may be a security vulnerability. Anthropic runs its security program through HackerOne, so she files the report using Anthropic's HackerOne submission form at https://hackerone.com/4f1f16ba-10d3-4d09-9ecc-c721aad90f24/embedded_submissions/new.

Her finished write-up links the Trust Center material, describes the Claude Code download records that come with usage analytics, and names HackerOne as the channel colleagues should use for future vulnerability reports.